**Q: One of our agents edited a memory document. Does the Claude Compliance API log that, and what IDs do I get?**

Yes. The Compliance API activity feed, read with `GET /v1/compliance/activities`, has an activity type called `platform_memory_updated`. It is recorded when an agent memory document's content or path was updated, so a change to the path counts as well as a change to the text.

Two ID fields are required on this activity: `memory_id`, which identifies the memory document, and `memory_store_id`, which identifies the memory store. Two more are optional and can be null: `memory_version_id` and `workspace_id`. Write your parser so it tolerates either being absent. To request only these activities, use the type filter:

```
GET /v1/compliance/activities?activity_types[]=platform_memory_updated
```